A junior associate has been asked to argue that a contract clause was waived, but the leading case she found points the other way. She wonders whether to write it up confidently and hope nobody notices.

The brief-section-drafter skill, part of the litigation-legal plugin in Anthropic's claude-for-legal GitHub repository, tells Claude not to present a weak argument as solid. An argument is weak when the authority cuts the other way, the facts don't support it, or the inference is a stretch. Claude is to flag it like this:

> "This point is weak — [authority] cuts the other way. Consider whether to press it (here's how you'd frame it), concede and pivot to [stronger point], or drop it. `[review — strategic call]`."

The flag lays out three options: press with a suggested framing, concede and pivot, or drop. The marker `[review — strategic call]` shows that the choice needs a lawyer's review.